# Worked example: restoring a plugin's hook on `devbox`

Priya uses Claude Desktop on Windows and opens SSH sessions on a Linux machine named `devbox`, where Claude Code runs. On her computer she installed a plugin from a plugin marketplace. It did not come from her organization, which neither limits hooks nor depends on this plugin's hook to block actions. A hook is the part of a plugin that runs a command, and this one never runs in her sessions on `devbox`.

She first looks for a notice of the form `<plugin> runs without its hooks on <host>` with a step attached. Had one appeared, she would have followed its step and opened a new session. She finds none, so she installs the plugin on the remote machine.

In a terminal on `devbox`, she types `claude`, and the shell can't find it. This is expected: the Claude Code that Desktop placed on the machine isn't on her `PATH`. She installs Claude Code on `devbox`, then installs the plugin there from the same marketplace she used on Windows. Back in Desktop, she starts a new session and confirms that the hook now runs.

Later, her connection to `devbox` begins to fail, and she turns to the colleague who manages the machine. She saves Desktop's log zip file and reviews its contents, because the files can contain names and other details from her environment. Her message includes the zip file, the host name `devbox`, and the time of the failure, since the logs may not say which host was involved.